**I thought my only choices were paying for a smarter Claude model throughout a long agentic job or settling for a faster one. Is there a middle path?**

There is: the advisor tool, which launched in beta on April 9, 2026. It paired two models. A faster executor model did the bulk of token generation at executor-model rates, and a higher-intelligence advisor model provided strategic guidance mid-generation. The target was long-horizon agentic workloads, where the pairing brought quality close to what the advisor model would deliver alone. The claim was close to advisor-solo quality, not identical to it. Claude API requests using the tool had to include the `advisor-tool-2026-03-01` beta header.